Adding a snow-depth service to a trail-grooming assistant took five minutes, and now every attempt to start a conversation returns a 400 error. The developer assumes the new service is down and emails its vendor.

An outage would look different on Claude Managed Agents (beta): a session whose Model Context Protocol (MCP) server is unreachable still starts and reports a `session.error` event. What session creation does check is the host of each MCP server declared on the agent, compared against the environment's networking. This environment uses `limited` networking, and under that mode a declared host that is missing from `allowed_hosts` (Java and PHP: `allowedHosts`; C# and Go: `AllowedHosts`) makes session creation fail with a 400 error.

Adding the snow-depth service's host to `allowed_hosts` resolves it. The alternative is setting `allow_mcp_servers` to `true` in the environment's networking, which turns the check off.